A volunteer maintaining a community choir's website says the rehearsal call is "built into the page", but the code he finds seems only to hand members a link. Before debugging, he needs to know which kind of integration he has. That is the first check in the Web Component View preflight runbook of the Zoom plugin, found in Anthropic's knowledge-work-plugins repository. The step is titled "Confirm Integration Surface". It asks him to confirm that this is a Meeting SDK embed path for Web Component View, and not a REST `join_url` only.

The same step carries a note about wrapper platforms, which it names as Web, React Native and Electron: they require extra runtime and bridge checks. If the choir later wraps the meeting in an Electron app, those extra checks belong on his list as well.